**Runbook entry for stream 404s**

*I'm writing on-call notes for our Claude Managed Agents integration. What causes should I list for a 404 on the event stream URL?*

List three causes:

1. **The path is wrong.** The session-level stream is `GET /v1/sessions/{session_id}/events/stream`, and a session thread's stream is `GET /v1/sessions/{session_id}/threads/{thread_id}/stream`. There is no `/threads/{thread_id}/events/stream` endpoint.
2. **An ID in the path is wrong.** Verify the session ID and, on a thread stream, the thread ID.
3. **The managed-agents beta header is missing entirely.** Managed Agents is in beta under `managed-agents-2026-04-01`, and the thread endpoints are beta-gated, so they don't exist without the header.

An unaccepted value in the `event_deltas[]` preview parameter belongs in a separate entry, because it returns a 400.